Trying out a revised skill before it reaches the default branch is possible in Claude Managed Agents (beta), because discovered skills mirror whatever state of the GitHub repository is checked out. A mount that specifies nothing uses the default branch. To have the session pick up `.claude/skills` from a different branch or from a particular commit, set it in the `github_repository` resource's `checkout` field (`Checkout` for C# and Go).